Treating an unlisted rate limit group as uncapped is a misreading of a Claude workspace's overrides. When a workspace has stored nothing for a group, it still operates under the organization's limits for that group. The Rate Limits API signals this case by leaving the group out of `data` in the default workspace response, which covers overrides only. Those inherited numbers can be read from `/v1/organizations/rate_limits`, or from the workspace endpoint with `include_inherited=true`.